**Where Claude for Healthcare documents FHIR API authorization**

A developer building a FHIR API needs a way to decide which apps may access which resources. The standard framework for this, according to Anthropic's Claude for Healthcare plugin, is SMART on FHIR, which rests on OAuth 2.0. The plugin explains it in `smart-auth.md`, a reference file shipped with its fhir-developer skill in the anthropics/healthcare GitHub repository. Anthropic labels the plugin experimental, intends it for evaluation against test or sandbox systems, and states that it has no validation for clinical use.